**Decision guide: which model in the scVI-Tools skill bundle matches your analysis?**

The scVI-Tools skill bundle is a skill for Claude that covers deep learning models for single-cell analysis. It is particularly useful to researchers who work with multi-batch experiments, multimodal assays such as CITE-seq and multiome, spatial transcriptomics or scATAC-seq, and who need guidance on model selection, parameter tuning and best practices. The table maps each analysis goal to the models that the bundle covers for it.

| Analysis goal | Models covered |
|---|---|
| Batch integration | scVI, scArches |
| Cell type annotation | SCANVI, CellAssign |
| Spatial transcriptomics deconvolution | DestVI, Tangram, cell2location, Stereoscope |
| Chromatin accessibility analysis | PeakVI, scBasset |
| Multimodal integration of CITE-seq data | TotalVI |
| Multimodal integration of RNA+ATAC data | MultiVI |
| Perturbation analysis | contrastiveVI |

Start from the goal. If samples from several batches have to be integrated, the candidates are scVI and scArches. If the task is to label cell types, look at SCANVI and CellAssign. Spatial deconvolution has the widest choice, with four models.

For multimodal data, the assay decides the model. CITE-seq points to TotalVI, while combined RNA and ATAC data points to MultiVI. Chromatin accessibility analysis is a separate task from RNA+ATAC integration and has its own models, PeakVI and scBasset. Perturbation analysis has one model, contrastiveVI.

Once a model is selected, the bundle continues to help. Each scvi-tools model that it covers comes with a step-by-step workflow, parameter tuning guidance and troubleshooting.